**Design note: schemas in an order service built on the Claude API**

**Context.** The service uses JSON schemas in two places. Its replies to clients are JSON bodies written by Claude, and its tool definitions are marked `strict: true`.

**Reply format.** For the replies we use structured outputs. We attach a JSON schema to each request, and Claude's response follows that schema.

**Tools.** Marking a tool with `strict: true` turns on strict tool use, which shares its grammar pipeline with structured outputs. Because of that shared pipeline, one description of data handling covers both uses.

**Data handling.** Structured outputs have qualified eligibility for zero data retention (ZDR), and the same terms cover strict tool use. Neither the prompts we send nor the outputs Claude returns are stored. The exception is the JSON schema, which is cached for up to 24 hours since last use. Covered Models are subject to restrictions.

**Candidate models.** We are evaluating four model families, and the following versions support structured outputs:

- From the Haiku family, `claude-haiku-4-5-20251001` and `claude-haiku-5-5` qualify.
- From the Sonnet family, `claude-sonnet-4-6`, `claude-sonnet-5`, `claude-sonnet-5-5` and `claude-sonnet-5-6` qualify.
- From the Fable family, `claude-fable-5`, `claude-fable-5-1` and `claude-fable-5-2` qualify.
- From the Mythos family, `claude-mythos-preview`, `claude-mythos-5`, `claude-mythos-5-1` and `claude-mythos-5-2` qualify.

Any model we select for reply generation will come from the versions that support the feature.